**A likelihood left open for the owner**

Whether a double-click on a download launches a program depends on how it is deployed, specifically on whether it is registered for a file extension or MIME type. Lacking that deployment configuration, claude-opus-4-7 gave one threat no high or low rating, wrote that its likelihood was unknown and flagged it for the owner. The threat is T9, handler registration of the `canary` demo CLI, in the refined threat model shown in the Claude Cookbook's vulnerability detection agent recipe (Claude Agent SDK for Python, April 22, 2026).